The List Sessions endpoint (`GET /v1/sessions`, a beta part of the Claude API that lists Managed Agents sessions) has this address on Claude Platform on AWS:

```
https://aws-external-anthropic.$AWS_REGION.api.aws/v1/sessions
```

The AWS region is embedded in the hostname. `$AWS_REGION` sits between `aws-external-anthropic` and `api.aws`, so the region value has to be filled in to form the host. The path after the host is `/v1/sessions`, the same path that follows `api.anthropic.com`.